Is the Bundle attached to a project, an environment or a member's account? If so, the Claude Tag API won't edit it, apart from deleting its credentials. The same holds for a Bundle attached to the organization, to a member's one-to-one chat with Claude, or to an Enterprise Grid as a whole. These are examples of unsupported attachments in the beta API, which only Claude Enterprise organizations can call. A change request for such a Bundle gets status `400` with `bundle_attachment_not_supported`.